**mcp-review@anthropic.com for Claude directory connector authors**

The address `mcp-review@anthropic.com` is the contact for authors of remote MCP servers listed in the Claude connector directory. It handles two kinds of request: listing edits that the dashboard at claude.ai/directory/manage doesn't offer, and escalations. Changes to listing metadata, company details, the display name, authentication, and file hosts are made in the developer portal itself rather than by email.